**Getting Claude Desktop onto Windows virtual desktops**

To make Claude Desktop available on Windows virtual desktops (VDI) and keep its data between sign-ins, IT handles the app and the data separately. Data survives on non-persistent virtual desktops only if each user's Windows profile is persisted. The app itself goes into the base image as an MSIX package, added by someone with administrator rights running the provisioning command from the support article "Deploy Claude Desktop for Windows".